**Q: Sim Francisco's election numbers came out close, so Anthropic is backing AI election forecasting now, right?**

No. Anthropic noted that Sim Francisco is an independent hackathon project that uses election forecasting as an example, and that this is not an Anthropic endorsement of AI-simulated election predictions as a use case. The results reported for the project, which placed second at the Claude Opus 4.8 Build Day hackathon, came from models with an October 2023 knowledge cutoff. Its synthetic San Francisco population forecast the 2024 presidential vote at 81.3% Democratic, against an actual 83.8%. For San Francisco's March 2024 Prop A, it forecast 70%, and the actual figure was 70.38%. Sim Francisco also tracks prediction markets such as Kalshi and Polymarket within a couple of points.